Niklas Gustavsson, Spotify's Chief Architect and VP of Engineering, called his use of Claude Code "fairly vanilla" in his Office Hours interview with Boris Cherny. He said he runs it in Max sessions in a terminal and usually has agents running in the background. He keeps between 5 and 10 tabs, plus panes so that a terminal is available for things like diffs. The result is a matrix of Claude sessions and matching terminals across a set of work trees.